**I planned separate handling for HTTP 429 and 529 in my Swift app. How do those show up through Apple's framework, and what do people do with them?**

Both arrive as the same case. Claude for Foundation Models (beta, OS 27) maps some Claude API errors onto Apple's `LanguageModelError`: rate limit errors (429) and overloaded errors (529) surface as `.rateLimited`, and a request that runs past the configured timeout surfaces as `.timeout`.

```swift
do {
  let response = try await session.respond(to: prompt)
  print(response.content)
} catch let error as LanguageModelError {
  // .rateLimited and .timeout arrive here.
} catch {
  // Other errors.
}
```

A common response to `.rateLimited` is to fall back to `SystemLanguageModel` for that turn, queue the request, or offer the user a retry.